Sofia handles deployments for a small fintech team. Their Java service has the Claude API address hard-coded, so pointing staging at a different host means editing code and rebuilding. Separately, a list-walking job has failed when a response came back with data missing.

Anthropic Java SDK 1.3.0, released on 2025-04-30, addressed both issues on the client side. It added support for setting the base URL, the root address to which requests are sent, through an environment variable, so each environment can supply its own value without a code change. It also made pagination robust to missing data. If Sofia's team is on 1.2.0 (2025-04-15) or earlier, upgrading to 1.3.0 gives them both improvements while staying on the 1.x line, before the breaking 2.0.0 release.